**What `schema_enforcement_failed` signals**

The value `schema_enforcement_failed` can appear as the stop reason when Claude Opus 5.6 produces a response that doesn't match the schema you supplied. Such mismatches are rare, and the stop reason applies to both structured outputs and strict tool use:

```text
stop_reason: "schema_enforcement_failed"
```

Claude Opus 5.5 never returns this value, so code written for it may have no branch for the case. Amazon Bedrock behaves differently and returns an error in place of the stop reason. Read the stop reason and deal with a failure first; only then parse the JSON or execute the strict tool call.